The egress gateway is a component of self-hosted Claude Managed Agents that you may choose to run. If you do, it connects to the hosts that you list for it, and it sends those hosts the credential values that you store for them. These connections are not part of the server's list of destinations, which covers only the server itself.